Larisa Cavallaro, an AI Automation Engineer at Zapier, connected Claude Cowork to the company's employee org database, Slack channels, team documentation, and Jira. She then asked it to identify operational bottlenecks across engineering. By her account, Claude ran 15 SQL queries in one Cowork session, synthesizing live data from six engineering systems: GitLab, Jira, Productboard, OpsLevel, Jellyfish, and incident tracking. All of that data is centralized in a Databricks warehouse, which she said now connects 11 source systems across Zapier's entire organization.